When a program reads Claude's answer as data, every later step depends on that answer having the expected shape. Suppose code pulls a name and an email address out of a sales message and then uses both values. If the email field is absent, the following step can fail. The Claude Platform feature built for this situation is called structured outputs: the developer states a specific schema, and Claude's response follows it so that the code can parse the result.